Three file extensions are covered when Claude Code works on an Elixir or Phoenix codebase with ElixirLS language server support: `.heex` for Phoenix HEEx templates, `.exs` for Elixir scripts and `.ex` for Elixir source files. Support for all three comes from a single Claude marketplace plugin, Elixir LS, listed as `elixir-ls-lsp`.